Dictation in Claude Whiteboards (beta) starts when you select the microphone next to the send button in the chat box. There are two ways to stop: select the microphone a second time, or press Escape. Stopping does not send anything, and your words remain in the box. To pass them to Claude, select the send button or press Return.